After a week of asking Claude Code for polished browser reports rather than terminal summaries, Dario noticed he was spending far more tokens on the same findings.

Those reports are Claude Code artifacts, live web pages published to claude.ai. Generating one uses output tokens like any other response, and a styled page takes more tokens than identical content as terminal text. The main contributors are inline CSS, JavaScript for interactive controls, and especially images embedded as data URIs.

Three habits lower the cost. Prefer SVG, or HTML and CSS, over embedded raster images for diagrams. Leave out interactivity you don't need. Have the page summarize large datasets rather than inline them in full. Dario can put all three in his prompt:

```text
Make an artifact of the load-test results. Draw diagrams in SVG, skip interactive controls, and summarize the dataset instead of inlining it.
```